**A working key that suddenly gets refused**

On Monday morning, the finance office's cost export comes back empty. Dana, the tenant administrator, checks the log and finds a 400 error with the code `tenant_usage_keys_disabled`. Nobody has revoked the key.

The export uses a tenant usage key, a beta feature of Claude for Government that reads usage and estimated cost across a tenant's organizations through the Analytics API. This code means that the **Tenant usage keys** setting is off. Turning that setting off refuses the keys' requests without revoking the keys, so Dana's fix is the setting itself:

1. In the tenant admin portal, go to **Settings > Config**.
2. Expand **Tenant usage keys** under **Admin Console**.
3. Turn on its switch.
4. Click **Save changes**.

If the setting doesn't appear there, Dana should contact her Anthropic representative.